**First step toward a worker fleet of your own**

Before a worker that you operate can serve a self-hosted Claude Managed Agents server, it needs an environment to serve and a key for that environment. Developers who know the hosted service may reach for the Claude Console here, but a self-hosted server handles this step through its admin CLI. Change into the top directory of the release archive, where the tool is located, and run the `bootstrap` subcommand of `cma-server-admin`. That one command produces both the environment and its environment key.